A beekeeping-supply shop has two developers, one writing Python and one writing TypeScript, and both want Claude to attach product photos on wholesale portals without hand-written path checks.

The browser toolset, in beta in the Claude Platform Python and TypeScript SDKs, ships a file policy for this: an object that confines uploads and downloads to chosen directories. Each SDK has its own class.

```python
from anthropic.tools.browser import BetaLocalFilePolicy
```

```typescript
import { BetaNodeFilePolicy } from "@anthropic-ai/sdk/helpers/beta/toolsets/node";
```

One developer then proposes renting a hosted browser. The shipped policy won't protect it. Its path checks run against the filesystem of the process that runs the SDK, so the protection extends only to a browser sharing that filesystem. A remote or hosted browser needs a different setup.